The ic-memo skill in anthropics/financial-services opens by telling Claude what to collect for an investment committee memo, either from the user or from prior analysis in the session. The list has eight items: company overview and business description; industry/market context; historical financials for 3-5 years; management assessment; deal terms (price, structure, financing); due diligence findings (commercial, financial, legal, operational); the value creation plan or 100-day plan; and returns analysis (base, upside, downside).